**How to clear a compromised MCP tunnel that was installed with `kubectl apply`**

Use this procedure for a Claude Enterprise MCP tunnel that an Owner has archived and whose tunnel stack you have stopped. Installs made with `kubectl apply`, including Kustomize, follow the Helm instructions wherever their tool has none of its own. Work in the install's own cluster context. The commands use the name `mcp-tunnel`; an install with another name uses that name in its place.

1. **Settle evidence.** Ask whether your security team needs it. If so, move one copy of the stored credentials into encrypted offline storage now, and keep it.

2. **Remove what can still run.** Delete the resources in this install's manifests from the cluster. On Argo CD, the counterpart is to delete an Application that you won't reuse, because automated sync brings the Deployment back.

3. **Find the Secrets.** Look for `mcp-tunnel` and each Secret that you created for a token, a certificate authority (CA) or a certificate.

   ```bash
   kubectl -n mcp-tunnel get secrets
   ```

4. **Delete and verify.** Edit the first line so that it names every Secret from step 3.

   ```bash
   kubectl -n mcp-tunnel delete secret mcp-tunnel tunnel-connect
   kubectl -n mcp-tunnel get pods,secrets
   ```

   Nothing from this install should be listed. The one exception, leftover renewal pods, applies to Argo CD.

5. **Clear a failed setup Job**, if the Job or its pods are still there.

   ```bash
   kubectl delete job,sa,role,rolebinding,netpol -n mcp-tunnel \
     --field-selector metadata.name=mcp-tunnel-setup
   ```

   Argo CD users who see an object stay remove its `argocd.argoproj.io/hook-finalizer` finalizer, for example with `kubectl edit`.

6. **Delete the backups.** Your own CA, if you deployed one, and every other backup are part of the deletion. Delete backups when no install uses the CA, and leave the evidence copy in place.